Three needs push a Claude API integration past the basic version of the code execution tool. One is REPL state that persists. Another is programmatic tool calling, where code in the sandbox calls the request's other tools. Claude Haiku 4.5 offers neither of those two. The third is use with `web_search_20260209`, `web_fetch_20260209` or later, which demand a newer code execution version. Any of these points to `code_execution_20260120` or later. Without them, Bash and file work is served by `code_execution_20250825`, which acts identically on all supported models.